**Am I right that the Mapbox connector for Claude has nothing for geometry, only directions and place search?**

No. Its listing in the Claude marketplace shows many tools with geometry or measurement names alongside `directions_tool` and `category_search_tool`. They are `area_tool`, `bbox_tool`, `bearing_tool`, `buffer_tool`, `centroid_tool`, `convex_tool`, `destination_tool`, `difference_tool`, `distance_tool`, `intersect_tool`, `length_tool`, `midpoint_tool`, `nearest_point_tool` and `nearest_point_on_line_tool`. That makes fourteen. Two further entries on the same tool list fall outside both geometry and routing by name: `feedback_tool` and `list_public_tokens_tool`. The connector, which links Claude to Mapbox's location infrastructure, offers these together with its routing, search and elevation tools.